Fergal Reid, VP of AI at Intercom, described the cost problem in customer support in Anthropic's Intercom case study. "Customer support is very expensive to deliver," he said. Reid explained that support reps spend a lot of time searching for authoritative answers, even for questions they have seen before. Businesses, in his account, are left choosing among slower response times, lower quality, or hiring to scale the team in an unsustainable fashion.